**My script treats `resolved_by: null` as "still pending" on spend limit increase requests. A colleague says that's wrong. Is it?**

Your colleague is right, so check `status` instead. In the Claude Enterprise Admin API (public beta, Enterprise plans with usage credits enabled), `resolved_by` is `null` in three cases: the request is pending, the resolving admin's account has since been deleted, or Anthropic support resolved the request.

When the field is populated, it takes one of two forms. A `user_actor` means an admin acted in claude.ai. That includes auto-resolution, where raising a seat-tier limit, enabling usage credit billing or raising the member's limit resolved the request, and the acting admin is recorded. A `scoped_api_key_actor` means the request was resolved through the Admin API.